**Q: Two people on my team have an MCP server named `github`. One loads in Claude Code and the other is blocked, under the same allowlist. How is that possible?**

Transport type can explain it when the allowlist mixes a name entry with a command entry:

```json
{
  "allowedMcpServers": [
    { "serverName": "github" },
    { "serverCommand": ["npx", "-y", "@modelcontextprotocol/server-filesystem", "."] }
  ]
}
```

An HTTP server named `github` is allowed by name, because the list has no `serverUrl` entries. A stdio server named `github` that runs `["node", "server.js"]` is blocked: once command entries exist, stdio servers must match a listed command, and the name no longer helps. A stdio server running the listed `npx` command passes under another name, such as `local-tool`.